**Troubleshooting the "Ask Your Org" project in Claude**

Enterprise search is the pre-configured "Ask Your Org" project on Claude for Work (Team and Enterprise) plans. It answers questions by searching the work apps you have linked through connectors, such as Slack or Microsoft 365.

*Symptom: a notice says that a connector failed.*
One failed connector does not stop the search. The project goes on to search the connected tools that still work and shows a notice about the one that failed. Reconnect that tool through Settings > Connectors. If the failure persists, contact an organization Owner.

*Symptom: connected tools aren't working.*
The cause may be outside your own account. Check whether the connector was recently disabled at the organization level. Also verify your authentication status in Settings > Connectors, and try disconnecting and reconnecting the connector that is causing trouble.

*Symptom: Claude is slow to respond in the search project.*
There are three possible causes: a search across many large data sources takes time, the network has connectivity issues, or the connected services are under high load. Narrow the scope of the search, search one tool at a time, and say more specifically what you are looking for.

*Symptom: a colleague gets different results for the same question.*
This is expected behavior. Enterprise search results are permission-aware, so people in the same organization do not all see the same results. Each person sees only the data that they have permission to access in each connected system.